`url` is a read-only attribute on each entry in `items` of the `anthropic_beta_organization_webhooks` data source, part of the Anthropic Terraform provider. It holds the HTTPS URL that deliveries for the webhook endpoint are sent to. Its type is String, and the schema marks it Sensitive. Among the nine attributes of an item, it is the only one that carries the Sensitive marking.